**The Files API as the download path for Agent Skills**

The Files API is how an application collects what an Agent Skill produced. Agent Skills on the Claude Messages API run in an execution container and write their `.pptx`, `.xlsx` and other files there. For each file, the Messages API response carries an ID. Passing that ID to the Files API downloads the file, either over HTTP with `GET /v1/files/{id}/content` or in the Python SDK:

```python
client.files.download(file_id)
```